Raj built an internal tool server for his biotech startup and linked it to Claude in Excel. A tester points out that a code appears in the browser's address bar during authorization and asks whether someone who copied it could get in.

The code alone is not enough. For MCP (Model Context Protocol) connector authorization, the Claude for Microsoft 365 add-ins use PKCE, Proof Key for Code Exchange. The add-in generates a random secret called a verifier on the user's machine. When sign-in starts, it sends only the SHA-256 hash of the verifier to the identity provider, and it keeps the verifier itself in browser session storage.

Turning the authorization code into an access token requires that original verifier, and the token endpoint rejects any exchange that does not present it. Someone holding just the code from the `pivot.claude.ai/auth/gateway-callback` URL therefore cannot redeem it.